**Worked example: overlapping savings ceilings on a Claude API bill**

Suppose an application inlines a long reference document in every Claude API request. For illustration, that document accounts for 40% of the bill. Two cost levers apply, and each has a savings ceiling, the most it could remove.

*Input hygiene* means trimming or deferring input tokens. Its ceiling is the share of input spend going to reference material, tool schemas or oversized media that such trimming would remove or defer. If the document can be deleted outright, this ceiling is the full 40%.

*Prompt caching* applies because the document is shared and byte-stable across requests. Its ceiling is the saving from re-billing that spend at the cache-read rate, a model-dependent fraction of the base input price. The figure is somewhat under 40%, since cached reads are still billed.

Adding the two would claim close to twice what the document costs. The ceilings are mutually exclusive because they claim the same tokens: a deleted document leaves nothing to cache. The correction has three steps:

1. Compute each ceiling unconditionally, as if no other lever existed.
2. Rank by size. Here hygiene comes first and caching second.
3. Deflate each ceiling for its overlap with those ranked above it. Caching loses the document's tokens and keeps only other shared input, such as the system prompt.

After deflation the shortlist cannot sum past the bill.

The ranking says where the money is, and it should be labeled as ranked by savings ceiling. It does not set the work order. Application follows a fixed sequence that opens with the free wins, which cost no output quality, and prompt caching comes first among them even though it ranked second here. Tradeoffs such as effort and model choice come last.